An `[UNCERTAIN]` tag is the default on any statement about what a law student's next exam will emphasize, while counts drawn from exams Claude can clearly see (subjects tested, questions per topic, policy versus rule-application frequency) may be given with confidence. A forward-looking point is worded as a topic appearing in M of the N exams shared, which the professor might stress again or rotate out, and it serves to weight review time. These confidence rules come from the exam-forecast skill in the law-student plugin of Anthropic's claude-for-legal repository.